A vending machine operator's restocking agent runs on `claude-sonnet-5` through the Claude API, and its tools use strict mode. The catalog has passed 200 tools. The developer would like most of them to load on demand, but she worries that each newly found tool will force the API to rebuild the grammar that strict mode relies on.

The tool search tool handles the on-demand part: tools marked `defer_loading: true` stay out of Claude's context until Claude discovers them by searching. On Claude 5.5 and earlier models, the strict mode grammar builds from the full list of tools, and deferred definitions are part of that list because they are sent in `tools` on every request. Combining `defer_loading` with strict mode therefore doesn't make the API recompile the grammar. That statement covers Claude 5.5 and earlier models only.